How much cash there is, how sales are trending, how deals are moving, what is committed this week, and what is urgent: these questions are answered on one page in Anthropic's small-business plugin. An accounting ledger (MYOB, NetSuite, QuickBooks, Xero, or Zoho Books) supplies the cash figure, while PayPal, Square and Stripe supply sales. HubSpot shows the pipeline, Calendar shows the commitments, and Slack together with Gmail or Microsoft 365 feeds the watch list. The skill that assembles this page is business-pulse.